**Q: New to Claude Code's sandbox. Where do I say which folders commands may read or write?**

Use `sandbox.filesystem`, which controls the paths that sandboxed commands can read and write. It is valid in any settings file: user, project, local, or managed. The value is an object with five arrays of paths and two Booleans:

- Arrays: `allowWrite`, `denyWrite`, `denyRead`, `allowRead`, and `ask`
- Booleans: `allowManagedReadPathsOnly` and `disabled`

The arrays widen or narrow access, and `disabled` turns filesystem isolation off. By default the key is unset, so Claude Code's default read and write limits apply until you add entries. A small example:

```json
{
  "sandbox": {
    "filesystem": {
      "allowWrite": ["/tmp/build"]
    }
  }
}
```